An Enterprise user of the new, merged Claude experience may open an earlier task that ran on their computer and find it read-only. That happens when an admin has switched Claude Cowork off for the user's role or for the whole organization. Either change is enough to cause it, because on Enterprise plans a Cowork task that ran locally depends on Cowork being on for both the role and the organization.